To find out which terms apply to a Claude for Education plan account, a user should look to their university's arrangement with Anthropic. The person to ask for specifics is the Claude for Education administrator. The document that actually governs use of the account is the agreement made between Anthropic and the university.